An architecture firm's assistant launches structural analyses that take minutes. Before letting Claude carry on talking during those runs, the developer checks whether the model in his config can do it and whether the capability is still experimental.

Async tools on the Claude Messages API are stable. The application answers a slow call with a `tool_result` block whose `status` is `"running"` and sends the outcome later. The supported models are:

- `claude-fable-5-2`, `claude-fable-5-1`, `claude-fable-5`
- `claude-mythos-5-2`, `claude-mythos-5-1`, `claude-mythos-5`
- `claude-opus-5-6`, `claude-opus-5-5`, `claude-opus-5`, `claude-opus-4-8`
- `claude-sonnet-5-6`, `claude-sonnet-5-5`, `claude-sonnet-5`
- `claude-haiku-5-5`

The set differs by platform. Claude Platform on AWS, for instance, offers the feature on no Claude Mythos model, so he should confirm his model and platform as a pair.